NetworkPolicy on Kubernetes and host firewall rules on Docker Compose are the recommended ways to limit the network reach of an MCP tunnel stack on Claude Platform (research preview). They apply to two tunnel components, the proxy and cloudflared. Both should be able to reach only the destinations listed in the MCP tunnel network requirements.